**Q: Where does the credential go for the review-item call on api.anthropic.com?**

In the `Authorization` header, as a bearer token. The direct Anthropic API example for Get Review Item, the beta Compliance API endpoint that returns a flagged message, passes it like this:

```bash
curl https://api.anthropic.com/v1/compliance/review/items/$ITEM_ID \
    -H 'anthropic-version: 2026-10-21' \
    -H "Authorization: Bearer $ANTHROPIC_API_KEY"
```

The credential also needs the right scope. In a Claude Console organization, use an OAuth token with `flagged_messages:read` whose user or service account has the Admin role. A Compliance Access Key needs `read:compliance_review_items`; a key of a parent organization, or of an organization under one, can use `read:compliance_user_data` or `read:org_audit` instead.